Four figures describe a batch of API requests in Claude's corrected async Python client: `total_responses`, `successful`, `errors` and `success_rate`, the last of which is 0 when the batch is empty. They are calculated only from the results list that the caller passes in, with nothing read from the client instance. The function that returns them is the `@staticmethod` `get_summary`, which can be called on the class itself:

```python
results = await client.fetch_all(endpoints)
print(f"Summary: {AsyncAPIClient.get_summary(results)}")
```

This design comes from the code review demo in the May 22, 2025 Claude Cookbook "Memory & context management with Claude Sonnet 4.6".